**New here: uploads are failing with a `cmek` error, and I need to give a group a plugin**

*I just took over our Claude Enterprise plugin admin scripts. Publishing returns `cmek_key_network_blocked`. Does that mean granting access through the Plugins API is broken too?*

No, that part keeps working. The error means that your organization's customer-managed encryption key is unavailable, which makes uploads, archive downloads, and served-version changes return `400`. Installation settings, which determine who can use an organization-owned plugin, work normally during the outage. These endpoints stay usable:

```
GET /v1/organizations/plugins/{plugin_id}/installation_settings
POST /v1/organizations/plugins/{plugin_id}/installation_settings/{target}
DELETE /v1/organizations/plugins/{plugin_id}/installation_settings/{target}
```

With them you can read the settings, set one for the whole organization or for one group, and remove either setting.